One is the ceiling on per-problem supports when Claude builds a tiered math worksheet with Anthropic's `k12-lesson-differentiation` skill. Only the Below tier receives such help; the At and Above worksheets carry none of these blocks. The support is printed immediately above the problem it serves, under the lead-in "For Problem N — ..." where N is the problem number, and it follows the fade governed by differentiation rules R4 and R7. The skill calls this element a scaffold block.